**Making one check matter more, or changing how it compares with the baseline**

Some checks in a Claude Code plugin eval case deserve a larger share of the score than others, and some need special handling when runs with the plugin are compared against runs without it. Both adjustments belong in the frontmatter of the grader file, such as `graders/criteria.md`. A bigger share of the run's score comes from the optional `weight` field. Scoring against the no-plugin baseline is governed by the optional `arm` field. These sit beside `type`, which tells `claude plugin eval` what kind of check to perform.